**How to fetch one real record with Claude Tag and verify it**

This exercise takes about 10 minutes in the public channel where your work happens. It shows you what Claude Tag can reach there and gives you practice checking its output.

1. Ask Claude for its list of tools and data sources:

   ```
   @Claude what can you access from this channel?
   ```

2. Choose one entry from the answer. Team tools on the list come from connections, which link the channel to software such as GitHub, Google Drive, a CRM, or the team calendar. Connections work the same for everyone who asks in the channel. If the tool you need is absent, ask whoever manages Claude Tag for the channel to connect it, since that person decides on connections and sets them up.

3. Tag `@Claude` and ask it to fetch one real item from the tool you chose.

4. Open the same item in the tool itself and compare it with what Claude posted. Ask three questions. Is Claude's version current? Is anything you can see there missing from it? Did Claude say where each figure came from?

5. Report any mismatch by replying in the thread, and watch Claude correct itself.

6. If a colleague is available, have them reply in the thread with one correction of their own. Claude takes it, because in a public channel anyone can shape Claude through corrections and through the channel's instructions. This step is the part that a direct message (DM) cannot do.

You are finished once you have compared Claude's result with the original item and told Claude about everything that did not match.